The payments engineer at a craft marketplace asks what happens when a customer finishes filling a cart with the assistant. Does the AI take the payment, or write out the link?

It does neither. In the shopping agent of Claude Commerce Agents (anthropics/commerce-agents), checkout hands off. The checkout card links to the business's own checkout route, or to the platform's hosted checkout URL. On a marketplace like hers there is one such URL per seller.

The work is split between two parts of the deployment. The backend returns the URL, and the host application renders it. The model never sees the URL. This matches the repository's general rule that nothing in it places an order or charges a card: `checkout` renders the cart for the host to complete.